Before a program can leave its old management credential behind, it needs another one to move to. You get it the way you would get a first key: through the usual creation steps for a Claude Console organization or for a Claude Enterprise organization, whichever you manage. Creating that key is step one of replacing an Admin API key, ahead of switching the program and deleting the old key.